# How to report a failed client tool to Claude

A client tool on the Claude API is one that your own code executes after Claude requests it with a `tool_use` block. These steps cover the case in which that execution throws an error, such as a network failure while fetching weather data.

**1. Answer the call anyway.** Send a `user` message with a `tool_result` block whose `tool_use_id` matches the `id` of the call, and set `is_error` to `true`. The same flag applies when the call itself was invalid.

**2. Put the error text in `content`.**

```json
{
  "role": "user",
  "content": [
    {
      "type": "tool_result",
      "tool_use_id": "toolu_01A09q90qw90lq917835lq9",
      "content": "ConnectionError: the weather service API is not available (HTTP 500)",
      "is_error": true
    }
  ]
}
```

With this result, Claude can try the tool again or explain the failure. An explanation might read: "I'm sorry, I was unable to retrieve the current weather because the weather service API is not available. Please try again later."

**3. Make the message instructive.** A bare `"failed"` leaves Claude to guess. Say what went wrong and what to try next, as in `"Rate limit exceeded. Retry after 60 seconds."` That context lets Claude recover or adapt.

**4. Cap the retries.** An error result may lead Claude to issue a fresh `tool_use` block for the same tool. Your loop should count those attempts and stop at a limit that you choose.